**Q: I'm new to this. When an LLM judges two answers side by side, does it matter which one I put first?**

It does. An LLM judge is a model used to score other models' outputs, and the audit checklist in Anthropic's eval-audit-and-sweep skill (cwc-workshops repository, `references/audit.md`) lists position bias among its known problems. The checklist says judges comparing two responses side by side systematically favour one position regardless of content. It offers two fixes. One is to randomise the A/B order for each example. The other is to score every pair twice with the positions swapped and average the two results. During an audit, Claude is told to check that the eval does one of these.